**`updatedToolOutput`**

`updatedToolOutput` is a field of `PostToolUseHookSpecificOutput`, the hook-specific output type for `PostToolUse` hooks in the Claude Agent SDK for TypeScript. It replaces a tool's output, and it works on all tools. Version 0.2.121 added the field and, in the same release, deprecated `updatedMCPToolOutput`.